**How to check before you change a Security posture attestation**

On the Security posture page in claude.ai, an attestation records how your organization stands on a security control. Anthropic stores only the control's latest attestation, in two parts: fields and a comment. Attesting again or clearing affects what is stored, so work through these steps first.

1. **Note what a new attestation overwrites.** Unless the save is refused, attesting again replaces the fields. These include the control, the value (Completed, Accepted risk, or Failed), the time of attestation, any end date, and the attesting person's account. They sometimes include a copy of an automatic or information-only control's value as it stood when the person attested.

2. **Consider the comment separately.** The comment is the saved written answer to a question the page can ask. A new attestation may keep it, replace it, or delete it.

3. **Ask whether a comment could be hidden.** Some data-handling settings, such as those of a HIPAA-ready Enterprise plan, can stop an organization from saving comments. If the attestation predates such settings, it might have a comment that is still stored but that the page does not display.

4. **Read a refused save as protection.** For a control with a hidden comment, the page usually declines a new attestation so that the comment survives.

5. **Talk to your Anthropic account team first if the hidden text might be needed.** Clearing the attestation deletes a hidden comment, and a new attestation that is allowed to save can delete it as well.